An ops team of any kind that wants Claude's help with managing vendors, documenting processes, managing change, planning capacity, tracking compliance or planning resources can use a plugin that Anthropic built for those six areas. Cowork, Anthropic's agentic desktop application, is its primary target, and Claude Code can run it as well. It is called the Operations plugin, and it lives in the GitHub repository anthropics/knowledge-work-plugins.